Before relying on a monthly report agent to fire by itself, a developer will want to see one real session from it. Claude Managed Agents (beta) lets a scheduled deployment, an agent that starts sessions on a cron schedule, execute outside that schedule. The session begins right away, and the resulting deployment run record has `"manual"` as its `trigger_context.type`. The call that does this is the `run` endpoint, which the Python SDK exposes as follows:

```python
run = client.beta.deployments.run(deployment.id)
```